A café owner in Toronto notices that the assistant flags expenses over 25 with no receipt, and wonders whether that is an American figure that should be adjusted by the exchange rate. In Anthropic's Small Business plugin it needs no adjusting. The plugin's currency and locale rule says thresholds are written as numbers in the stored currency, not as USD figures.

The numbers `0.50`, `25` and `200` are the plugin's rounding and attention cut-offs, the points at which a skill flags something, as in "flag a difference over 0.50." They apply in whatever currency the business invoices in. The rule calls them judgment lines, not legal ones, and says they do not need converting. For the café, 25 means 25 in its own invoicing currency. Legal thresholds are treated separately and must name their law.